**Q: How did Thariq Shihipar figure out whether Claude could cleanly remove filler words from the Fable launch video?**

A: He asked Claude to explain the underlying tools. Shihipar, who works at Anthropic, recounts in his July 6, 2026 field guide to Claude Fable 5 that he already knew Claude could use code to edit videos and transcribe them. What he wasn't sure of was whether it was accurate enough. He therefore asked Claude to explain how transcription like Whisper worked, and whether he would be able to accurately cut out things like ums or large pauses using ffmpeg. The video was edited end-to-end with Claude Code.